**A reviewer flagged my code: "don't remove attachments until the conversation is over." But the message thread has everything once it's created, doesn't it?**

Your reviewer is right. A message thread on the Claude API (beta header `message-threads-2026-08-12`) holds three things: the conversation that the API sends to the model, the `system` and `tools` from the create request, and a fingerprint of the fixed fields, which the API uses to check later requests. Files are different, because the thread holds only references to them. Every file that the conversation uses must stay available for as long as you use the thread, including files from early turns that your continue requests no longer send.